**Auto-pause** acts on an agent in three ways when risk detection, the session review feature in self-hosted Claude Managed Agents, pauses it. Every running session of the agent stops. New sessions are blocked. The sandboxes of all the agent's sessions are ended. The last effect outlives the pause, because resuming the agent does not bring those sandboxes back.